**What differs between Claude API usage tiers?**

*Only throughput, or something else too?*

Two things differ from tier to tier: spend limits and rate limits. Every Claude API usage tier has its own set of both. Rate limits cover how much traffic your organization can send, currently measured in requests per minute (RPM), input tokens per minute (ITPM), and output tokens per minute (OTPM). Spend limits are a separate kind of limit that also varies by tier. When comparing tiers, look at both kinds instead of throughput alone. Limits are set at the organization level, and the Claude Console shows your organization's current tier and limits.